# Worked example: one managed project over time in Claude Desktop on 3P

An administrator of Claude Desktop on third-party platforms (3P), with all devices on 20.10192.0 or later, publishes one entry in the `managedProjects` array. The entry has four fields:

```json
{
  "managedProjects": [
    {
      "id": "release-notes",
      "name": "Release notes",
      "description": "Draft release notes in the company's format",
      "instructions": "Write one short paragraph for each change, and name the team that made it."
    }
  ]
}
```

Ana, Ben, and Chidi each receive a copy. Ana leaves hers unchanged, Ben rewrites the description, and Chidi deletes his.

**The administrator edits `instructions`.** Ana's copy picks up the new text. Ben's doesn't, because a change reaches only copies whose name, description, and instructions the user hasn't altered. Chidi still has nothing, as a deleted copy doesn't come back for that user.

**The administrator lists an entry with the `id` `release-notes-2`.** A new `id` means a new project for everyone, so Ana, Ben, and Chidi all get it.

**The administrator removes `release-notes`.** Ana and Ben keep their copies of the original project.

**The administrator adds a question-answering project.** In the in-app configuration window, the **Add** menu under **Managed projects** includes **Ask your org**. Claude uses it to answer questions about the organization from whichever connectors the user has on, so Ana and Ben may be drawing on different connectors.